A general counsel at a company that sells software to other businesses is skeptical. Her friend runs legal at a consumer app, and she doubts one assistant could suit them both. The cold-start interview in Anthropic's privacy-legal plugin (claude-for-legal repository) starts from the same doubt. The skill says privacy practices vary widely by company: "A B2B SaaS processor has almost nothing in common with a consumer app controller." So the interview works out which kind the company is before anything else. Its purpose is to learn how this particular privacy team works: which regulations actually apply to it, what it will and won't agree to in a data processing agreement (DPA), and what a good privacy impact assessment (PIA) looks like there as opposed to elsewhere.